Explicit and implicit requests can both trigger tools under the MCP connector, the beta Messages API feature for remote Model Context Protocol (MCP) servers. With a Jira server attached, a supported model such as `claude-sonnet-5-5` may call a tool for "search Jira for open bugs", which names the service, and for "what's blocking the release?", which does not. The system prompt is where a developer steers how readily the model calls MCP tools.